A server on self-hosted Claude Managed Agents 0.20.0 may refuse to start because of a custom header name carried over from 0.18.0. The newer release interprets `_` as `-`, which can produce two problems. A name can turn into a reserved one, as `x_api_key` does by becoming `x-api-key`, and that entry has to be removed. A pair of names distinguished only by underscore versus hyphen collapses into a duplicate, so one must go. Review these names under `inference.headers`.